A high school band director needs a new metronome and a set of music stands, and she is tired of opening a separate browser tab for every big store to see who charges less. Shopping by Supraise, a plugin listed in the Claude marketplace, puts that comparison in one place. It lets Claude shop across major US retailers, including Amazon, Walmart, Target and Best Buy, so she can compare prices and look for gifts without visiting each site. She adds the plugin from its marketplace listing with the "Add to Claude" button and then describes what she wants in the chat. Payment happens on Supraise, the service behind the plugin, when she decides to buy.